Attributing Claude spend to individual API keys within each service tier means asking for both dimensions at once. Claude Platform's beta Usage and Cost Analytics API does this through repeated `group_by[]` values, up to five in a request:

```
GET /v1/organizations/analytics/cost?starting_at=<start>&group_by[]=api_key_id&group_by[]=service_tier
```

Here `model`, `workspace_id`, `product` and `actor` weren't grouped, so they come back as `null`; add any of them to break the data down further. When sending this from curl, pass `--globoff` on account of the square brackets.